The rules engine of a board-game companion app sends a full rulebook at the top of each request, followed by the player's question and a growing trail of card-lookup results. Replies feel slow and the bill keeps rising, since the same opening text goes out every turn.

Prompt caching on the Claude API addresses this: it caches prompt prefixes, the opening portion of a prompt, to reduce both cost and latency.

The developer also plans to drop stale lookups with context editing, a beta feature (header `context-management-2025-06-27`) that clears specific content, such as old tool results via `clear_tool_uses_20250919`, before the prompt reaches Claude. These two features are not independent. Context editing interacts with the prompt cache, so an app using both should plan them together and learn how that interaction works before tuning either one.